Registering an end customer on the Claude API, so that its requests can be attributed to it, takes one SDK call that creates a user profile. The accessor is spelled according to the language. TypeScript code uses camel case and calls `client.userProfiles.create(...)`. Python code uses an underscore and calls `client.user_profiles.create(...)`:

```python
profile = client.user_profiles.create(  # TypeScript: client.userProfiles.create
    name="Example Corp",
    access_type="passthrough",
    external_user_details={"reference_id": "cust-123"},
)
```